A harbor authority's berth-scheduling tool uses Claude through C# in a fairly unusual way, and its lone developer skips testing whenever a dependency update changes only the middle number. She reasons that she touches nothing undocumented, so nothing can break.

Avoiding internals removes one risk with the Anthropic C# SDK, but another remains. The `Anthropic` package generally follows SemVer, the scheme in which breaking changes normally come with a new major number, yet it may ship a backward-incompatible change in a minor version when that change is not expected to impact the vast majority of users in practice. "The vast majority" is not everyone, and a few applications could still be caught. The practical step is to build and test the scheduling tool against each new minor version of `Anthropic` before deploying it, instead of treating the update as automatically safe.